**Does Zoom's `/report/users` endpoint give me the meetings one particular person ran?**

No, that path serves a different report. In the Zoom Meetings API, `GET /report/users` gets active or inactive host reports, and its operation ID is `reportUsers`. Meeting reports for one user come from the longer path that includes the user's ID, whose operation ID is `reportMeetings`:

```
GET /report/users/{userId}/meetings
```

Both operations appear under the Reports tag of the Meetings reference in the Zoom plugin for Claude (anthropics/knowledge-work-plugins), and both are relative to the base URL `https://api.zoom.us/v2`.